Someone curious about where geothermal power is used could ask Claude, "I was reading about renewable energy and geothermal energy sounds neat. What countries use it?" A better request drops the chat and gives orders: "Identify three countries that use geothermal energy. Include generation stats for each." Swapping the question for an instruction that opens on a verb is how Claude Academy's "Building with the Claude API" course illustrates directness in prompting.